**I expected the `.pptx` from an Agent Skill to land in my working directory. It didn't. Where is it?**

It is in the execution container. When an Agent Skill runs on the Claude Messages API, generated files such as `.pptx` or `.xlsx` are written inside that container, and the response carries a file ID for each one. Fetching a file is a second step through the Files API. With the Python SDK, pass the ID from the response:

```python
client.files.download(file_id)
```

Over raw HTTP, the equivalent request is:

```
GET /v1/files/{id}/content
```

If one request produced both a presentation and a spreadsheet, the response holds a separate ID for each, so download them one ID at a time.